Grading in a Claude Managed Agents outcome, which is a session's graded task, is kept isolated from the choices the agent made. The grader is auto-provisioned, has a separate context window, and returns a pass/fail explanation that feeds the agent's next iteration. The criteria come from the developer as markdown that spells out a check for each one. They can be written inline as `{"type":"text","content":"…"}`, or uploaded a single time through the Files API and referenced from many sessions as `{"type":"file","file_id":"…"}`. This markdown document is the outcome's rubric.